**`cmek_key_revoked` is reserved, not yet returned**

`cmek_key_revoked` is defined as a `provenance.reason` for `content_unavailable` messages in Claude Enterprise Compliance API local session transcripts. It covers content encrypted under the organization's customer-managed key when that key is unavailable, for example revoked. The local session messages endpoint does not currently return it, because an unusable key makes the request fail with 503 Service Unavailable. Clients should still include a branch for the value for forward compatibility.